**Narrowing user activity to members, groups or a project**

A Claude Enterprise administrator may want activity only for certain members, RBAC (role-based access control) groups, or a chat project. Two values of one dimension match either value, while values of different dimensions must all match. Up to 100 conditions fit in a request, and any dimension other than `user_id`, `rbac_group_id` or `project_id` gets a 400 response. The project and group dimensions cannot be used together. Each condition is a `dimension:value` entry, such as `filter[]=rbac_group_id:{id}`, in the `filter[]` parameter of the Claude API's beta endpoint `GET /v1/organizations/analytics/users`, which needs the `read:analytics` scope.